**`data`, `has_more` and `next_page` in the List RBAC Roles response**

The Claude API's List RBAC Roles endpoint (`GET /v1/organizations/rbac_roles`, beta, Claude Enterprise organizations only) returns three top-level fields. `data` is an array of `BetaRBACRole` objects, one per role. `has_more` is a boolean indicating whether more results exist beyond this page. `next_page` is an opaque cursor string, or null.

```json
{
  "data": [
    {
      "id": "rbac_role_016J8xVtKpDq3Wy9ZmN2hR4s",
      "created_at": "2024-10-30T23:58:27.427722Z",
      "display_name": "Project Editor",
      "source": {
        "type": "built_in"
      },
      "type": "rbac_role",
      "updated_at": "2024-10-30T23:58:27.427722Z"
    }
  ],
  "has_more": true,
  "next_page": "eyJjdXJzb3IiOiAicmJhY19yb2xlXzAxIn0"
}
```